**Limit models by role?**

*Claude Enterprise. Can I control which models a team gets, and cap effort?*

Yes to both, through the Models tab of a custom role. When you configure models for the role, you select which models it can use. Three further settings are optional:

- a maximum effort level, set per model
- a default model for the role
- a default effort level for the role

Create or edit the role in Organization settings > Roles, assign it to the team's group, and click "Save role." The settings reach only members whose role is set to "Custom," because members with the User, Admin, or Owner role take their permissions from those roles directly.